When a vote in a Model Context Protocol (MCP) Working Group lacks quorum, fails to pass, or produces a contested result, the group's Lead escalates the question to Core Maintainers. That is the last of three stages. Before it comes the formal vote, and before the vote comes lazy consensus, the default stage where silence counts as consent. The group tries each stage in order. SEP-2149, a Final process proposal created 2025-01-15, calls the outcome of this progression WG Consensus and uses it for binding Working Group decisions.